The platform team at an online furniture store runs a nightly script that inventories every area where the company uses Claude. The output looks one row short. Product-description generation runs in the organization's original space, yet that space never appears in the results, and a teammate has started adding it by hand.

The script calls List Workspaces, the Claude Platform endpoint that returns an organization's workspaces, the units that separate API usage by project, environment, or team. The absent row is the default workspace, which every organization has. List Workspaces includes it only when the request passes this parameter:

```
include_default=true
```

Once the script passes `include_default=true`, the default workspace is listed along with the others, and the manual patch can be deleted. A different script that cares only about workspaces the team created can leave the parameter off.